**Finding a file in a claude-for-legal plugin**

To change which MCP servers a first-party `claude-for-legal` plugin connects to, a contributor edits that plugin's `.mcp.json`. Its name, version, description and author sit in `.claude-plugin/plugin.json`. Skills live one per directory at `skills/<name>/SKILL.md`, subagents are defined in `agents/<name>.md`, and hook configuration goes in `hooks/hooks.json`, which most plugins ship as an empty stub. Documentation is in the plugin's `README.md`, and the practice-profile template is its `CLAUDE.md`. The list of all plugins, one entry each, is the marketplace manifest `.claude-plugin/marketplace.json`.